The Compliance API, an Anthropic API used by compliance teams, gained a new capability that Anthropic announced on August 11, 2026. It now returns transcripts of Cowork and Claude Code sessions that run on users' own machines. At announcement the capability was in beta and offered to Enterprise organizations, and the changelog entry listed it under the Desktop surface.